**Q: If my Claude Code slash command says nothing about tools, does it just go with whatever the conversation has?**

It does. Tool access for a command is set by `allowed-tools`, a field in the YAML frontmatter at the top of the command's Markdown file. According to the command-development skill in Anthropic's plugin-dev plugin, the field specifies which tools the command can use, accepts a string or an array, and inherits from the conversation by default. The skill says to use it when a command requires specific tool access. Its example in string form names three tools plus Bash for git commands only:

```yaml
---
allowed-tools: Read, Write, Edit, Bash(git:*)
---
```